While planning a desktop agent client, Tomás read several MCP proposals about labelling tools and noticed that they overlapped without fitting together. He began a spreadsheet to compare them himself and wondered whether anyone was looking at the whole picture.

Someone is. The MCP Tool Annotations Interest Group was formed for this exact gap. Its charter, dated 2026-04-20, explained that six independent SEPs (proposals in the process through which the Model Context Protocol specification is changed) were proposing changes to tool annotations. Each of the six addressed a real problem, but together they lacked a coherent, cross-cutting perspective, which a dedicated group could supply. Tomás can bring his comparison to the group, whose work includes evaluating existing and proposed annotations and recommending how annotation design can stay coherent. The group's output is recommendations; it does not make binding decisions.